**Code review: Claude Code managed settings for a company without Claude Enterprise**

The company routes Claude Code through an LLM gateway and wants engineers on Sonnet 5.x and Haiku models. The submitted managed settings were:

```json
{
  "model": "claude-sonnet-5",
  "availableModels": ["claude-sonnet-5", "haiku"]
}
```

The author added: "We can block the rest in the Claude Console later."

**Comment 1: the Console can't do that.** The Claude Console has no control for restricting models. Disabling models from an admin console is a Claude Enterprise feature found in claude.ai. Without that plan, even when members authenticate through the Anthropic API, `availableModels` in managed settings is the tool, so this file has to do the whole job.

**Comment 2: Default is uncovered.** The `model` key only picks the initial model. A user can still choose Default in `/model`, and `availableModels` alone can leave Default on the account's runtime default. Add `enforceAvailableModels`:

```json
{
  "model": "claude-sonnet-5",
  "availableModels": ["claude-sonnet-5", "haiku"],
  "enforceAvailableModels": true
}
```

Keep at least one listed model that every member can use. Otherwise, under the default prefix matching, someone on Default can run a model outside the list.

**Comment 3: keep `model` after any move to Enterprise.** The organization default model that Enterprise admins set in the claude.ai admin console reaches only sessions authenticated with the Anthropic API. For an LLM gateway deployment, the `model` key in managed settings remains the way to set a default.

**Comment 4: know what Enterprise restrictions skip.** Organization model restrictions apply when a member signs in or uses their own API key. They don't apply to organization-scoped credentials such as organization service keys, since those aren't tied to a user.